A developer at a property management company is writing an OAuth MCP server that lets staff file maintenance requests through Claude. The tools must call the company's separate ticketing system. Since each request from Claude already includes an access token, the temporary secret identifying the signed-in person, he plans to forward it to the ticketing API.

That shortcut isn't allowed. The access token that Claude sends is only for the MCP server, and the MCP specification forbids passing it on to another API.

He needs a separate secret for any other API that his tools call. In this case the MCP server uses its own API key for the ticketing system. The access token still does its job inside the MCP server, where it tells his code which staff member is filing the request.